The WordPress Lead Generation & CRO - Automations.app plugin, listed in the Claude marketplace, includes these six skills: `wordpress-blog-traffic-lead-capture`, `wordpress-contact-quote-form-optimizer`, `wordpress-lead-follow-up-builder`, `wordpress-lead-generation-audit`, `wordpress-lead-quality-attribution` and `wordpress-missing-leads-troubleshooter`. Every skill name begins with `wordpress-`, and the plugin as a whole audits a WordPress site URL to turn more visits into qualified leads, quote requests, demo bookings and subscribers.